A startup founder is told by investors that a product cannot stand out unless the company trains its own AI. She looks for a company that chose otherwise. Spellbook, which makes Claude-powered contract agents for lawyers, runs no model of its own. It tried fine-tuning, the further training of an existing model, early on and abandoned it.

In Anthropic's case study, CEO Scott Stevenson said, "We've built an incredibly differentiated product by building on top of foundation models and capturing the gains of their continued improvement." Foundation models are general-purpose models such as Claude. The case study adds that each new model has pushed the ceiling higher and that Spellbook is built to capture whatever comes next. Stevenson places most of Spellbook's value in "the harness that goes around the models," and much of that engineering goes to handling Microsoft Word, whose formatting specification runs over 5,000 pages.